**Spending large-model tokens only where reasoning is needed**

Delegated research is mostly searching, reading and extracting, which uses many input tokens and little hard reasoning. In a Claude Managed Agents (beta) multiagent session, a worker's tokens are billed at its own model's rates, so the bulk reading can go to a cheaper model. The resulting design has two agents, each made with `client.beta.agents.create(...)` in the Python SDK. One is a low-cost reader on `claude-haiku-5-5`, for example "Web researcher". The other is a coordinator on `claude-opus-5-6` that keeps planning, verification and synthesis. This arrangement is the lead/worker pattern.